The Auto Dialer reference in the Zoom plugin for Claude, `references/auto-dialer.md` in the rest-api skill, sets out its own role: it is meant for endpoint discovery and inventory. It also says what the skill's `examples/` directory, which it refers to as `../examples/`, is for. Those examples show orchestration patterns, and the reference warns against treating them as the canonical source of path names.